Restricting Claude Code to the GitHub MCP (Model Context Protocol) server by name would be unreliable, because anyone can call their own server "github". Matching on the URL avoids that, so an administrator puts a `serverUrl` entry in `allowedMcpServers` within `managed-settings.json`. To stop any other allowlist from counting, the administrator adds `allowManagedMcpServersOnly`:

```json
{
  "allowedMcpServers": [
    { "serverUrl": "https://api.githubcopilot.com/*" }
  ],
  "allowManagedMcpServersOnly": true
}
```

Servers that users add won't load unless they match. A list made purely of URL entries also shuts out all user-added stdio servers.